"What would the top tier at high effort have scored?" goes unanswered when a Claude migration passes early in a cost-reduction search, because that search avoids the priciest model and effort pairings by design. The number is usually wanted once. Getting it takes a single extra run, of that top-tier high-effort pairing or of the above-grid frontier tier at low effort, declared in the plan as a quality-reference cell separate from the cost search. Tight budgets can omit it.